Aiko, a game developer, made three commits this morning without pushing them. She then started a parallel Claude Code session with `claude --worktree physics-tuning`, and none of the three commits appeared in the new checkout.

The Claude Code setting `worktree.baseRef` explains this. It decides where a new worktree, a separate working directory on its own branch, starts from, and it takes two values. `"fresh"`, the default, branches from the repository's default branch on the remote, usually `main`, which gives a clean tree that matches the remote. `"head"` branches from the current local `HEAD`, so unpushed commits are carried along.

Aiko got the default, which is why her morning's work was absent. Setting `worktree.baseRef` to `"head"` gives her new worktrees that include it. If she is already inside a worktree, `"head"` means that worktree's own `HEAD`.